# How to move a plugin marketplace to a new host in Claude Desktop on 3P

A plugin marketplace is a catalog file, `marketplace.json`, that lists Claude plugins. Administrators register it with an entry in `allowedPluginMarketplaces`. Editing that entry's `repo`, `url`, or `path` has a side effect: Claude Desktop on 3P sees a new marketplace and uninstalls the plugins of the old one. When the new source holds the same marketplace, the following procedure keeps users' plugins in place.

1. Bring every device up to Claude Desktop 3.6556.1 or later.
2. Publish the new source with the marketplace `name` and the plugin names unchanged. If the old catalog looked like the file below, the new one still says `acme-internal` and `expense-policy`.

```json
{
  "name": "acme-internal",
  "owner": { "name": "Acme IT" },
  "plugins": [
    {
      "name": "expense-policy",
      "source": "./plugins/expense-policy",
      "description": "Answers questions about Acme travel and expense policy"
    }
  ]
}
```

3. Make a single configuration change that deletes the old entry and adds the new one. Set `expectedName` on the new entry to the marketplace name with identical letter case, here `acme-internal`.
4. Keep `expectedName` on the entry afterward. A device that hasn't loaded the new source yet and finds no `expectedName` removes the old marketplace and uninstalls its plugins.

At the next sync, `expense-policy` remains installed for the users who had it. It now runs whatever the new source lists under that name, and the `installationPreference` of the new entry is the one that applies.